**Limiting sandboxed commands to hosts the organization approves**

To have Claude Code's sandbox network proxy turn away every host that managed settings don't allow, even one Claude names for a command in auto mode, an administrator defines a managed host list for Bash sandboxing. Two cautions apply. Any host on the list can receive data from sandboxed commands, so the list should be no longer than developers require. Filtering is done by hostname, so domain fronting may remain possible. The hosts go in `sandbox.network.allowedDomains`, and `sandbox.network.allowManagedDomainsOnly` is set to `true`.